After moving her invoice-processing agent from Claude Sonnet 4.6 to a newer model, a finance engineer finds the progress checklist in her dashboard empty. Her Python code has not changed.

The cause is which built-in tools Claude Code offers by default. The task-tracking tools `TodoWrite`, `TaskCreate`, `TaskGet`, `TaskUpdate`, and `TaskList` are available by default only on Claude Opus 4.7, Claude Sonnet 4.6, Claude Haiku 4.5, and earlier models. On every other model they aren't available unless you opt in, and that includes model IDs that Claude Code doesn't recognize.

Her Claude Agent SDK application therefore has two routes: opt in to the tools for the newer model, or stay on one of the models that has them by default. This default set applies in Claude Code v2.1.268 and later, which the TypeScript Agent SDK bundles from v0.3.268.